# Who Can Reach a Discord Bot Connected to Claude Code

The Discord plugin, kept under `external_plugins/discord` in Anthropic's claude-plugins-official repository on GitHub, links a Discord bot to Claude Code through an MCP server. Several layers decide whose messages get through, and the outer ones belong to Discord.

Discord permits direct messages (DMs) only between accounts that share a server. The bot's audience therefore follows from where it is installed. In one private server, only that server's members can reach it. In a public community, every member can open a DM.

Installation is governed by the **Public Bot** toggle on the Bot tab of the Discord Developer Portal. It is on by default and controls who can add the bot to new servers. With it off, only the owner's account can install the bot. This is the first gate, and Discord enforces it rather than the plugin's process.

A DM that does arrive meets the plugin's `dmPolicy`, which handles senders who are not on the allowlist. Under the default, `pairing`, an unknown sender receives a 6-character code and the message is dropped. The owner runs `/discord:access pair <code>` from the assistant session, which adds the sender to `allowFrom` and sends a confirmation on Discord. `/discord:access deny <code>` discards the code without notifying the sender.

Two stricter values exist, set with `/discord:access policy <value>`. The `allowlist` policy drops such DMs silently, with no reply. It suits the point when everyone who needs access is already listed, or when pairing replies would attract spam. The `disabled` policy drops everything, including allowlisted users and guild channels.